**We're a big team thinking about automating a shared task board with Claude agents in Notion. I've been assuming Notion treats the automation and the question of who's allowed to do what as one connected problem. Is that how they see it?**

Yes, that matches what Notion product manager Eric Liu told Anthropic about External Agents, the Notion feature built on Claude Managed Agents. His example was 20 or 30 people working on the same shared task board, where the difficulty is making sure the right person is brought in at the right point. Liu said Notion thinks of solving the automated workflow as also solving the permissions and collaboration problems, and added: "Those go hand in hand."